Plain `JSON.stringify` seemed sufficient for the approval dialog of a sneaker-resale agent until emoji and invisible characters from product pages showed up in it unchanged. The agent is TypeScript, running `claude-sonnet-5-5` with the SDK's browser toolset (beta).

When the toolset's `confirm` callable asks a person about a call, the page URL and the call's input can both contain text from the page, so characters outside printable ASCII must be escaped first. Anthropic's example uses this helper:

```typescript
const shown = (value: unknown): string =>
  JSON.stringify(value, null, 2).replace(
    /[^\n\x20-\x7e]/g,
    (match) => `\\u${match.charCodeAt(0).toString(16).padStart(4, "0")}`
  );
```

It serializes with two-space indentation, then rewrites every match as `\u` plus four hex digits. The pattern spares newlines and the printable range `\x20` to `\x7e`; all else is escaped. Apply it to `ctx.input` and, when the tab has a URL, to `ctx.tabURL`.